**Turning a PDF file into a string the Claude API accepts**

Getting from a PDF on disk to a base64 string for a Claude API document block takes four steps in Python: open the file in binary mode, read its bytes, encode them, and decode the result to text. The Claude Cookbook PDF notebook performs them with `open(file_name, "rb")`, `pdf_file.read()`, the standard library's `base64.standard_b64encode`, and `.decode("utf-8")`. Here `file_name` is the path to the PDF:

```python
import base64
with open(file_name, "rb") as pdf_file:
    binary_data = pdf_file.read()
base64_encoded_data = base64.standard_b64encode(binary_data)
base64_string = base64_encoded_data.decode("utf-8")
```